Terraform 1.0 is the minimum version for managing Anthropic resources as code, and Terraform 1.11 is the minimum for a configuration that sets write-only secrets (arguments that Terraform never stores in state). Those are the version requirements of the Anthropic Terraform provider. With a suitable version in place, this declaration adds the provider to a configuration:

```terraform
terraform {
  required_providers {
    anthropic = {
      source = "anthropics/anthropic"
    }
  }
}
```